`LifecycleConfiguration` on the Enterprise Frontier Safeguards (EFS) Amazon S3 bucket includes these cleanup rules. Noncurrent versions under `slab/`, `media/`, `safeguards-data/slab/` and `safeguards-data/media/` expire after 3 days. Inventory reports under `inventory/` and `safeguards-data/inventory/` expire after 14 days. Incomplete multipart uploads are aborted 7 days after initiation, and expired delete markers are removed. Keep every rule as the CloudFormation template writes it, because a bucket that lacks a required rule or adds an expiry rule fails "Test setup" or a later check.